Spend totals pulled for Claude Enterprise come out too low if a script stops after the first response, because a single call holds at most 1000 rows. The script should continue requesting pages for as long as `has_more` is true. It should also treat each amount as cents, possibly fractional, with the discount already applied, and allow for differences from the invoice. These rules apply to the beta Analytics API cost report at `/v1/organizations/analytics/cost`.